**Custom tools versus the MCP connector: aren't these two names for the same thing?**

They are separate Claude Platform features. Both connect Claude to tools, and they differ in what you have to run. With custom tools, Claude asks for a call, your code executes it, and your code returns the result. A shipping-rate function that lives in your own application would work this way.

The MCP connector links Claude to remote MCP servers so that it can call the tools those servers offer, and you don't run an MCP client of your own. To choose between them, look at where the tool lives. Logic that your code will execute suits custom tools, and tools already available on a remote MCP server suit the MCP connector.